**A coding-only setup for contract programmers**

A small robotics company brings in three contract programmers for a firmware project. The operations manager wants their loaner laptops to offer just the coding workspace in Claude Desktop on third-party (3P), and he has been planning to explain by email which parts of the app to ignore.

Configuration handles this directly. The workspace is Code, the embedded Claude Code interface, which runs the same engine as the standalone CLI with a graphical session manager. To give users only Code, he sets `desktopHome` to `off` and keeps Code on:

```json
{
  "desktopHome": "off"
}
```

Code is on by default, so keeping it on means not setting `isClaudeCodeForDesktopEnabled` to `false`, the value that turns Code off. He sets the key where the loaner laptops get their configuration, such as an MDM profile.